**Having Claude work through a website**

A developer wants Claude to open a library's online catalog, read the listings and interact with the search page. The job calls for moving between webpages, reading what they show and acting on them. On Claude Platform, the developer supplies the environment by running the browser, and Claude navigates, reads and interacts within it. The feature built for this arrangement is the browser use tool.